building-tools is a skill in the Celigo plugin for Claude that is for building Celigo tool resources. A Celigo tool is a reusable building block: it encapsulates lookups, imports, transforms and branching behind input/output contracts. Once built, a tool is callable from several places on the platform, including flows, APIs, AI agents and MCP servers.